**Decision guide: where to open Claude in Chrome, and which browser to use**

Claude in Chrome, Anthropic's browser extension, has three entry points. The right one depends on how much of the job lives in the browser.

*Is the work entirely on the page in front of you?* Open the side panel, which suits cases where nothing else needs to be open. The panel runs a full Claude Cowork session, so any skills, plugins and connectors you have already built are available there, and nothing has to be set up in the browser.

*Is the browser one step in a longer job?* Start from Claude Cowork. The extension on its own navigates, extracts information and takes actions. In combination, Chrome collects information from the web and Claude Cowork produces the deliverable, whether an Excel workbook, a PowerPoint deck or a formatted report, without you copying and pasting.

*Are you building the site you want tested?* Use the extension from Claude Code.

A second choice arises inside Claude Cowork, which now has a built-in browser of its own. That browser needs no installation and is fully separate from your own browsing. Claude in Chrome, by contrast, works in your browser, where you are already signed in. The default depends on your history:

- If you are new to browser use, Claude uses the built-in browser.
- If you already use Claude in Chrome, it remains your default.

Both stay available in Cowork, and you can change the default at any time under Settings → Cowork → Preferred browser.